**I've been hand-writing the code that takes Claude's tool inputs, finds my function, and sends the output back. Does the TypeScript SDK have anything that automates this? We don't use Zod.**

Yes: `client.beta.messages.toolRunner()`, found under the `beta` namespace of the Anthropic TypeScript SDK. It runs tools in the Messages API and handles both directions of the exchange that you have been coding by hand. It routes the inputs generated by the chosen model to the right tool, and it returns that tool's result to the model.

Zod is optional. The SDK's tool helpers accept two ways of describing a tool's input, Zod schemas or JSON Schemas, so you can stay with JSON Schema and still run the tools through `toolRunner()`.